Fast scanning logic doesn't guarantee that a file check finishes on time, because the time Anthropic needs to send the file frame to your AI security server is counted too. When the frame is large and the link is slow, the exchange can time out. The default allowance is 10,000ms, which is also the top of the 1 to 10,000ms range. Claude Enterprise organizations, the only ones with Inference hooks, control this allowance through **File verdict timeout (ms)**.